**Which Java SDK release supports API version 2026-10-21?**

Java developers who need API version 2026-10-21 got support for it on the date in its name, 2026-10-21. That support was marked as a breaking change and came with a new major version number: `anthropic-sdk-java` moved from 2.75.0 to 3.0.0. Filtering the spend limit list by `workspace_id` and working with the `usage_tier` scope type also arrived in Anthropic Java SDK 3.0.0.